Amara, a wedding planner, just paid for Claude Pro after learning that the Free plan does not include the Outlook add-in. Back in Outlook, the side pane is still on the sign-in step, and she wonders whether the payment worked.

After an upgrade from Free, Claude for Outlook needs a fresh sign-in, started from the Claude pane. The button to select depends on what the pane shows:

- "Start over", if the sign-in code has expired.
- "Continue in browser", if the code still shows. In new Outlook on Windows, this button reads "Continue in a new window".
- "Log in", which is the third way to sign in again.

Amara uses new Outlook on Windows and upgraded quickly enough that her code is still visible, so she selects "Continue in a new window" and signs in again.